**Q: Rank these by cost for content moderation: human review, traditional ML, Claude.**

Human moderation systems sit at the top, with costs even higher than traditional machine learning (ML). Traditional ML methods are expensive in their own way, since they require significant engineering resources, ML expertise and infrastructure spending. Claude comes in at a much lower cost, and it's also quicker to set up: a sophisticated moderation system can be operational in significantly less time. Wanting a cost-effective and rapid implementation is one of the key indicators for choosing an LLM such as Claude over a traditional ML or rules-based approach.